**Q: I thought Anthropic's `ant` CLI had no Amazon Bedrock option and that I'd need other tooling. Still true?**

That belief is out of date for `ant` 2.15.0 or later, which can select Amazon Bedrock. Two things trigger it: the `ANTHROPIC_BEDROCK_REGION` environment variable or the `--bedrock-region` flag. On an older install, upgrade first. Bedrock sits near the end of the CLI's credential order, where the first match wins. It comes after API keys, auth tokens, named profiles, Workload Identity Federation, and the Google Cloud, Claude Platform on AWS and Microsoft Foundry settings, and ahead of only the active or default profile on disk. If Bedrock isn't chosen, look for an earlier source such as `ANTHROPIC_API_KEY`.